**Responding to a possibly exposed key**

If a key used by a Claude Managed Agents (beta) agent may have leaked, the service that issued the key is where you rotate it. On the Managed Agents side, interrupt the affected sessions, because losing a secret does not stop them. Expect that a token fetched earlier with that key is still sitting in the sandbox. To make live sessions lose the secret itself, without restarting them and possibly after some delay, archive or delete the credential or the vault that stores it.